`permissions.deny` replaces the deprecated `ignorePatterns` configuration in Claude Code. The key is an array of permission rule strings that lists blocked tool uses. With rules such as `Read(./.env)`, Claude Code excludes matching files from file discovery and search results, denies reads of them, and blocks the Edit and Write tools on those paths.

```json
{
  "permissions": {
    "deny": ["Read(./.env)"]
  }
}
```